The triage skill ships in the repo that accompanies Anthropic's May 27, 2026 guide "Using LLMs to secure source code." Despite its name, it handles both verification and triage of vulnerability findings. It runs multi-vote verification on each finding, deduplicates across runs, and re-ranks findings by derived exploitability. According to the guide, its output is "a short, ranked, owned list instead of a raw dump."